**My outcome came back `satisfied`. I figured that closes the session for good, so do I need a fresh one for follow-up work?**

You can keep the same session. In Claude Managed Agents (beta), a terminal result (`satisfied`, `max_iterations_reached`, `failed` or `interrupted`) ends the outcome, the rubric-graded task you defined, and the session itself stays reusable. From there you can continue conversationally with `user.message` events, or send another `user.define_outcome` to start new graded work.

History is retained across chained outcomes. For example, after an outcome that built a financial model, you could ask a question about the model in a plain message, or define a second outcome for a written report, all within the session that holds the earlier work.